After a dozen rewrites of the prompt, a film studio's developer still has no good answer for the largest rights packages, and wonders whether splitting documents is worth building at all. The app summarizes agreements with Claude through the Claude API.

Meta-summarization is an advanced strategy for complex scenarios, beyond standard prompt engineering techniques. It means cutting the text into chunks, summarizing each chunk, and having Claude combine those summaries into one. Whether the studio needs it depends on the input:

- It is essential when a document exceeds Claude's context window.
- It is essential when multiple related documents are summarized together, as with a rights package.
- It is not strictly necessary when the whole document fits in the context window.

Even in that last case, the technique often captures important details that a single-summary approach missed, so the developer can compare both approaches on the shorter agreements.